**Email Campaigns - Automations.app: what the plugin is and what it needs**

Email Campaigns - Automations.app is a plugin listed on the Claude marketplace (claude.com/marketplace/plugins). It supplies 14 AI agent skills for setting up email campaigns in Poptin and managing them afterward. A skill here is a named set of instructions for one kind of task. The plugin is instruction-only: adding it does not link a Poptin account, and Poptin has to be connected separately.

One skill, `connect-poptin-campaigns`, deals with that connection. It connects Poptin for campaign work or troubleshoots the connection. Its job includes choosing the right MCP (Model Context Protocol) endpoint, account or REST authentication, and diagnosing missing tools.

According to its listing, the plugin spans both the preparation of a campaign and its delivery and review. On the preparation side, the listing names connecting with OAuth, drafting newsletters and promotions, and using saved templates or importing custom HTML. It also names three audience tasks: previewing eligible subscribers, building reusable segments, and managing contact properties.

For delivery and review, the listing names checking sender readiness, personalizing safely, sending a test, and scheduling with explicit approval. The remaining items are comparing campaign analytics, designing A/B tests, and using Poptin's documented REST API.